# Recipe: a Python guard against unsupported model IDs in Claude Managed Agents

**Problem.** Your team keeps agent settings in configuration files, and you want to catch a mistyped or unsupported model ID early. An agent in Claude Managed Agents bundles a model with its system prompt, tools, MCP servers and skills, and the model has to be one that the feature supports.

**Solution.** Record the 20 supported IDs by family and check against them in plain Python.

```python
SUPPORTED = {
    "fable": ["claude-fable-5-2", "claude-fable-5-1", "claude-fable-5"],
    "mythos": [
        "claude-mythos-5-2", "claude-mythos-5-1",
        "claude-mythos-5", "claude-mythos-preview",
    ],
    "opus": [
        "claude-opus-5-6", "claude-opus-5-5", "claude-opus-5",
        "claude-opus-4-8", "claude-opus-4-7", "claude-opus-4-6",
        "claude-opus-4-5-20251101",
    ],
    "sonnet": [
        "claude-sonnet-5-6", "claude-sonnet-5-5",
        "claude-sonnet-5", "claude-sonnet-4-6",
    ],
    "haiku": ["claude-haiku-5-5", "claude-haiku-4-5-20251001"],
}

def is_supported(model_id):
    return any(model_id in ids for ids in SUPPORTED.values())
```

**Discussion.** Opus has the most entries, with seven. Mythos and Sonnet have four each, Fable has three, and Haiku has two. Only two IDs end in a date, `claude-opus-4-5-20251101` and `claude-haiku-4-5-20251001`, and the guard matches them only when the date is included. Mythos alone has a preview entry, `claude-mythos-preview`. Among the Sonnet IDs, `claude-sonnet-4-6` is the only one from the 4 series.

**Caveat.** Managed Agents is a beta feature, identified by the beta header `managed-agents-2026-04-01`. The beta status holds on each of the four platforms that offer it: the Claude API, Amazon Bedrock, Claude Platform on AWS, and Claude Models on Google Cloud (Anthropic managed).